Last quarter, a sales operations lead got Claude to reproduce her pipeline analysis correctly on old data. Now the new quarter's output is ready, and she is about to forward it unread.

Claude Academy's Claude 101 course warns against that step. Validating an AI approach to data analysis, by testing it against results you already know, builds confidence but does not eliminate responsibility. When you apply the validated approach to new data, three duties remain:

- Check that the numbers make sense, based on what you know about the work.
- Take accountability for the final report.
- Stay transparent about AI's role in the analysis.

Before sending, the lead reads the figures against what she knows of her team's deals. She issues the report as work she answers for, and when her director asks how it was produced, she explains the part Claude played.